# Glossary: Timing Terms in Claude Prompt Caching

These entries define the terms that decide when a request on the Claude API can reuse a cached prompt.

**Breakpoint.** A `cache_control` marker on a block of the prompt. Caching is a prefix match on the exact bytes up to that marker.

**Lookback window.** The distance that a breakpoint searches backward for an earlier cache entry: at most 20 positions.

**Position.** The unit of the lookback window. On the Claude API, an unbroken run of `tool_use` blocks occupies a single position, and an unbroken run of `tool_result` blocks occupies another. A turn with many parallel tool calls therefore leaves the previous request's entry within reach.

**Readable entry.** A cache entry that other requests can use. An entry reaches this state only after the first response begins streaming.

**Fan-out.** Sending N requests that share a prefix. Launched simultaneously, all N pay full price, because none can read what the others are still writing. Sending one, awaiting its first streamed token rather than its full response, and then releasing the remaining N-1 lets those read the entry.

**Pre-warm.** A request with `max_tokens: 0`, sent at startup or on an interval. The API runs prefill, writes the cache at the breakpoint and returns immediately, so the first real request avoids cache-miss latency. No output tokens are billed, but the normal cache-write charge appears in `cache_creation_input_tokens`.

**TTFT.** Time to first token, the delay that a pre-warm lowers for the next real request. The trade is worthwhile only when three conditions hold together: users notice first-request latency (chat, voice or other interactive apps, not background jobs), the shared prefix is large enough that a cold write is noticeably slow, and a moment exists before traffic, such as app startup, worker boot, post-deploy or the start of a scheduled window.